Months ago, the volunteer developer at a community radio station wrote a helper for Claude Code that pulls a gig calendar from a local venue's website and drafts on-air announcements. He reviewed it then and has considered it safe ever since.

The helper is an Agent Skill, a folder of instructions and code that Claude uses when relevant. In Claude Code, Skills have the same network access as any other program on the computer, so the fetch works. It is also the weak point. Skills that fetch data from external URLs pose particular risk, because the fetched content might contain malicious instructions.

His authorship doesn't settle the matter. Even a trustworthy Skill can be compromised if its external dependencies change over time. His review covered the venue's page as it was then, and the page can change while `SKILL.md` stays exactly the same.